**The Question auto-continue timeout row in `/config`**

Running `/config` in Claude Code normally offers a row labeled **Question auto-continue timeout**, which controls how long an unanswered `AskUserQuestion` dialog idles before continuing. Your choice there is saved to user settings. If the row is missing, check whether your organization's managed settings or the `--settings` flag already supply a value, because Claude Code hides it for as long as either one does. The underlying key is `askUserQuestionTimeout`, and its scope covers user and managed settings.